A cinema chain with 140 theaters plans one small showtimes server per building, each reachable by Claude, and named after the building, as in `Grand_Plaza 7`.

In a Claude Enterprise MCP (Model Context Protocol) tunnel, each server is reached through a route, a single line pairing a name with an internal URL. Names are limited to lowercase letters, digits, and hyphens, so this building's line would read:

```yaml
grand-plaza-7: http://grand-plaza-mcp.example.corp:8080
```

The count is the larger problem. The tunnel stack needs at least one route, and with more than 100 routes the tunnel client can't connect. The failure isn't confined to the extra entries: none of that client's routes work, including ones that were healthy before. Putting 140 routes on this tunnel client would take every theater offline for Claude, so the plan has to keep its routes at 100 or fewer.